# Troubleshooting an Enterprise Frontier Safeguards Case bucket on Amazon S3

The Case bucket is where Anthropic writes Safety Cases (requests to investigate messages) and Transcripts (readable copies of those messages), and where your team writes responses. Enterprise Frontier Safeguards is in beta.

**Test setup fails after a retention change.** Look for a direct edit to the lifecycle rules. A bucket that has lost a required rule, or gained an extra expiry rule, fails **Test setup** or a later check. The supported way to keep cases, Safety Notices and responses longer is to set `ReviewExpiryDays` in CloudFormation, or `review_expiry_days` in Terraform, when deploying the setup file.

**A case file never shows `closed`.** Check whether someone moved, edited or deleted `review-cases/<id>.json`. Anthropic updates that object in place, and without a valid file to find, it doesn't write the closed one. Never move or edit the file, and don't delete it while `status.type` is `open`.

**A reviewer can read but can't save a response.** Reading takes `s3:GetObject`, `s3:ListBucket` and `kms:Decrypt`. Saving adds `s3:PutObject` on `review-responses/*` and `kms:GenerateDataKey` on the bucket's key, so confirm both.

**A reviewer sees more key names than intended.** Their `s3:ListBucket` grant probably lacks an `s3:prefix` condition. This matters because `transcripts/` can also hold requests unrelated to any Safety Case.

**A script finds no Transcript folder for a `wrkspc_` ID.** Folders under `transcripts/flagged/` are named by the workspace's UUID, or `default` when the messages name no workspace. Take the path from the `object_key` of each `transcripts` entry.

**A Transcript is missing.** An `object_key` of `null` means Anthropic kept no copy, and the object can also simply be absent. The entry's `item_id` still identifies the message, since it is the `id` of the Messages API response.